An office manager at a small tech company has two chores on her list: keeping receipts filed with the right accounting entries, and adjusting the settings of the finance system when the founders ask. She wonders whether a Claude add-on touches either one.

QuickStart, the accounting plugin in the Claude marketplace, lists three tools in each area. Its preference tools, named for settings, are:

```
discover_preferences
read_preferences
set_preferences
```

Its attachment and file tools are:

```
list_record_attachments
set_record_attachment
upload_temporary_file
```

The names in the first group refer to finding, reading and setting preferences. Those in the second refer to listing a record's attachments, setting one, and uploading a temporary file. All six are among the 24 tools shown at claude.com/marketplace/plugins/quickstart.